Kwame, a network engineer, is tidying the list of Claude organization IDs that his office network permits. He considers keeping only the company's top-level ID, expecting it to cover the divisions.

It doesn't. Under centralized management, in beta on Enterprise plans, tenant restrictions (the list of allowed organization IDs in the `anthropic-allowed-org-ids` header) already apply to the parent organization console at admin.claude.com. A network that uses them must keep the parent organization ID on the list along with the child organization IDs, because the parent's ID doesn't cover the children.

Dropping the parent ID is also a mistake, since parent owners and admins on that network then can't manage the parent console. The parent organization ID is on the console's General page, and the Organizations page shows each child's ID.